**`msg.type === "assistant"`: extracting text from Agent SDK messages**

The `"assistant"` message type is the one to filter for when human-readable output is wanted from the TypeScript Agent SDK. Its `msg.message.content` holds blocks, and the code keeps those of type `"text"`, maps them to `block.text` and joins them. The same code applies to messages from `query()` and from `session.stream()` of the V2 API, which was removed in 0.3.142.

```typescript
if (msg.type === "assistant") {
  const text = msg.message.content
    .filter((block) => block.type === "text")
    .map((block) => block.text)
    .join("");
  console.log(text);
}
```